A price-comparison service lets Claude Sonnet 5 visit retailer sites. Its developer sends a one-sentence test prompt and is surprised that the request counts thousands of input tokens before any page has loaded.

The extra tokens come from declaring the browser use tool. A Messages API request turns it on with a single entry in `tools`:

```json
{"type": "browser_toolset_20260801"}
```

With the default member tools, such as `navigate`, `read_page`, and `screenshot`, that entry adds roughly 6,600 input tokens to the request. The figure is about 6,670 on Claude Sonnet 5 and about 6,610 on every other model that supports the tool. The overhead pays for two things: the definitions of the member tools and the tool use system prompt. Browser use follows standard tool use pricing, so the developer should include this amount in the estimate for each request that declares the toolset.